A platform engineer named Sunil already watches his company's services in an observability tool. Colleagues have started handing long file-heavy tasks to Claude Cowork, and he wants to see those tasks request by request in the same tool: which model handled each one, how many tokens it used and how long it ran.

For a Claude Enterprise organization, OpenTelemetry fits this need. It streams Cowork events into the observability tools a team already uses. For each request in a Cowork session, the events give the model, the token counts, the estimated cost and the duration. That detail helps Sunil judge how agentic the work is, meaning how much of it involves Claude running code or working with files and returning finished results. When he shares the numbers, he labels the cost column as an estimate, since that is what OpenTelemetry reports.